**Q: I want to route by directory group in Claude for Government, but I can't find the section, and a colleague can't find our new group in it. What are we missing?**

The **Provisioning rules (SCIM)** section appears in the Claude for Government console only once SCIM, the protocol your identity provider uses to push users and groups, is connected. Its rules match on directory groups that have synced, and you select them from a picker. A group your identity provider hasn't synced yet won't be listed there.

Be deliberate once you start editing. Adding, reordering, or removing provisioning rules can move users who are already placed in an organization.